**Q: Who's behind the expert content in Guidepoint's Claude plugin? I'd heard it was people with an investing background, but I wanted to confirm before relying on it for research.**

You heard correctly, at least by Guidepoint's own account. The company says its offering for Claude is powered by its in-house team of former investment analysts. Guidepoint also claims that it combines "institutional-grade quality with the volume needed for decision-critical work." Both statements are Guidepoint's description of itself in its Claude marketplace listing. On volume, the listing gives a number: Claude draws verbatim excerpts from 100,000+ compliance-reviewed expert interview transcripts, each linked inline.